`anthropic_skill` and `anthropic_workspace` both lose more on destruction than their Terraform entry. With Anthropic's provider, which is in beta, destroying an `anthropic_skill` deletes every version of that skill. Destroying an `anthropic_workspace` archives the workspace for good, and its API keys end with it. Read the plan before running `terraform destroy` or `terraform apply`. For how other types behave, see the provider's deletion protection page and the Terraform Registry.